A firmware company's coding agent issues `cd drivers` in one call and `ls` in the next, and the listing shows the top-level folder. Exported variables vanish between calls too. The developer copied the shell handler from Anthropic's orchestration mode example for the Claude API.

The cause is a deliberate simplification. The contract of the Anthropic-defined `bash_20250124` tool describes a persistent session, but the example runs each call in a fresh subshell for clarity. In its Python version, every command is a new `subprocess.run` of `bash --norc -c`, starting in the same directory. A `restart` request simply returns "Shell restarted." because no lasting shell exists.

A production agent should back the tool with a long-lived shell. That makes the working directory, the environment and the `restart` action behave as the tool's contract describes. The declaration `{"type": "bash_20250124", "name": "bash"}` stays the same, and the developer replaces the handler behind it.